**I stored an API key as an environment variable in a vault, but when my Managed Agents agent looks at the variable in bash, it isn't my key. Is it corrupted?**

That's the intended behavior. In Claude Managed Agents, an `environment_variable` vault credential is keyed by `secret_name`, which is the name of the environment variable. Inside the sandbox, that variable holds only an opaque placeholder. The real secret is substituted into the outbound request at egress, meaning after the request leaves the sandbox. Substitution happens only on requests to the credential's allowed hosts, and covers headers and body, not the URL path. This credential type is not yet supported on self-hosted sandboxes.